With a trial approaching, a litigator named Owen has no time to recheck the rules bundled in the community skill he maintains. Users will soon see a staleness warning, and he considers simply moving the date forward to keep it quiet.

The freshness guide for the legal-builder-hub plugin in Anthropic's claude-for-legal repository advises against this. The `last_verified` field in `SKILL.md` frontmatter records when the author last confirmed the bundled references against their sources. The guide says a skill that keeps bumping this date without actually re-verifying is worse than one that lets the date go stale. It gives the reason directly: "The stale date is honest about what the author did. The bumped date is a claim the user relies on."

Owen leaves the date alone until he has opened the URLs in `verified_against` and confirmed that his references still match.